Last week Oluwaseun found a bug in his team's Model Context Protocol (MCP) server by exploring it by hand. His safeguard since then has been a sticky note reminding him to recheck before each release. He wants the build pipeline to do the checking.

The MCP Inspector's command-line mode fits, because it can produce JSON for an automated assertion. The recommended pattern is to run the CLI with `--format json` and `--stored-auth-only`, then pipe the output to `jq -e`:

```bash
mcp-inspector --cli --server-url https://api.example.com/mcp --transport http \
  --method tools/list --format json --stored-auth-only \
  | jq -e '<condition>'
```

He replaces `<condition>` with a `jq` expression for what must hold true. The `--stored-auth-only` flag makes a missing token fail fast instead of starting interactive OAuth. This is the final step of the Inspector's development loop, after exploration and edge testing.